Contacts in HubSpot's `Customer` or `Evangelist` lifecycle stages do not belong on a list of leads to call, and Claude is instructed never to put them there. This exclusion is an approval gate in `lead-triage`, the skill in Anthropic's Small Business plugin that scores inbound leads and ranks the ones worth a call today. The skill draws its list from contacts in the `Lead` or `MQL` stages instead.